# Design note: wrapping Claude Tag's Get Bundle Plugins in an internal tool

**Goal.** Our admin tool needs a command that takes a Claude Tag Bundle and prints the identifiers of the Plugins it holds. The Claude API method for this is Get Bundle Plugins, a beta organization endpoint called as `GET /v1/organizations/claude_tag/bundles/{bundle_id}/plugins`.

**Input.** The command needs one argument, because the path has one parameter. `bundle_id` is a string containing the Bundle's identifier. Bundle identifiers start with `capp_`, so the tool can reject an argument without that prefix before making a request.

**Headers.** The endpoint accepts `anthropic-version` and `anthropic-beta`, and both are optional. The first is a string. The second is an array of AnthropicBeta values, so our configuration stores it as a list rather than a single value. Keeping both in configuration lets us change them without editing the command.

**Failure handling.** Four errors are specific to this method: `organization_level_scoped_api_key_required`, `api_key_scope_missing`, `compliance_configuration_restricted` and `claude_tag_writes_not_enabled`. All four share HTTP status 403, so branching on status cannot distinguish them. The tool prints the code from `error.details.error_code` in the response body along with the status. It also needs a fallback path, since the general HTTP errors of the Claude API can be returned here as with any other method.

**Output.** The command prints Plugin identifiers, one per line, taken from the response's `plugin_ids` array.